**Writing a marketplace entry's `source` path**

In a Claude Code plugin marketplace, an entry's `source` can give the path to the plugin's files. A marketplace maintainer should write that path as a plain relative path using forward slashes:

```text
./plugins/my-plugin
```

If the path crosses a symlink, keep that symlink pointed inside the marketplace directory. Claude Code won't install or load a plugin whose source path it can't resolve inside that directory.